**`microsoftAuthBroker: required` (Claude Desktop on 3P)**

`required` is the value of the managed key `microsoftAuthBroker` that makes Microsoft 365 sign-in fail without the OS identity broker (Web Account Manager on Windows, the Company Portal SSO extension on macOS) in Claude Desktop on 3P, the third-party deployment. With it, the refresh token stays held by the broker. Update all devices before setting it, because an older version treats `required` as `disabled` and signs in through the browser. Linux does not support this value.

```json
{"microsoftAuthBroker": "required"}
```